Lucia consults for two companies and has a separate Claude organization for each. With a remote link open to a Claude Code session for the first client, she opens another terminal, runs `/login`, and picks the second client's organization. The first window then prints:

```text
Remote Control disconnected — signed-in claude.ai account or organization changed on this machine — run /remote-control to start a session for the current account, or /login to switch back, then /remote-control
```

Claude Code shows this line during a Remote Control session when the user signs in to a different claude.ai account or organization on the same machine, and makes the switch outside the Claude Code session. Her `/login` in the other terminal was exactly that. Only Remote Control ended, and her local session keeps running without it.